**Briefing: what company-wide Claude access changed at Cyera**

**Subject.** Cyera, a cybersecurity company, gave its roughly 1,500 employees access to Claude, with Claude Code for R&D and Claude Cowork for the rest of the company. All statements below come from Anthropic's Cyera case study.

**Reason for broad access.** Joe Tustin, Cyera's Principal Technologist, Applied AI, rejected prohibition as a policy. "Saying no AI is not a strategy," he said. "You end up with people that use AI on their own, completely outside their company's network." The case study notes that Cyera's own customers show this pattern, with employees who lack an AI tool at work finding one without their security team's oversight.

**Broadest effect.** Snowflake was where the rollout reached furthest. Opening analytics to the whole company put Snowflake in front of people who had never queried it, and VP of AI Steve Klementowski reported that "Everyone in the company is doing self-service analytics now." For the analytics team, this meant less time spent producing reports and more spent improving the data and context behind employees' queries.

**Shift in how time was spent.** The case study says the same reallocation showed up across the company. In Tustin's account, employees were turning to work that had been part of their job all along but that "they never had time to do." He added a view about morale: "Once people get to that point where they're like, now I'm creating things because I'm having fun, I think people are enjoying it a lot more."